**Q: My cost spreadsheet counts only Claude's visible text as output. I treat reasoning and tool calls as internal plumbing. Reasonable?**

That undercounts. In a Claude API conversation combining thinking and tools, each output component is billed as output tokens. On the turn where Claude requests a tool, that covers the thinking block, the text response and the tool use request. The same rule applies to whatever Claude generates on the following turn, after you post the `tool_result`.

Context window accounting is broader. On both turns every input and every output occupies space. For the tool result turn, the input includes the tools configuration, the user message, the returned thinking block, the earlier text, the tool use block and the tool result.